**Why no comment appeared after closing the terminal session**

You chose to post findings to your `github.com` pull request, ended the Claude Code session while the cloud review was still running, resumed the conversation later, and found no comment on the PR. That result is expected with ultrareview (`/code-review ultra`, research preview, posting on v2.1.227 or later). An interactive session is the only place where Claude Code remembers the posting choice, and the post is triggered when findings reach that session, so it has to stay open through the end of the review.